**Is there a per-request way to skip EFS for ineligible customers, so everything stays in one workspace?**

Use a second workspace instead. Enterprise Frontier Safeguards (EFS), in beta for customer traffic, applies to every request in a workspace that has it on. Customers who aren't eligible don't get EFS through your platform, and their Claude requests go through a separate workspace with EFS off. A platform with a mix of customers therefore runs at least two: one with EFS on, which can carry many eligible customers' requests, each tagged with the ID of a user profile (the API record that tells one customer's requests apart from others), and one with EFS off for the rest.